**`schema_enforcement_failed`: what you get and what you pay**

`schema_enforcement_failed` is the stop reason that Claude models later than Claude 5.5 can give when a structured outputs response doesn't conform to its JSON schema. Code shouldn't expect much from such a response: the `content` field can hold nothing, and the JSON can end partway or be missing altogether. The Claude API bills you for the response regardless of how little it contains.